A developer at a small bike shop has an MCP server and wants customers to pick parts from an interactive panel inside the chat. She needs to know which library covers the browser half and which covers the server half.

The `apps-sdk-messages.md` reference answers this. It belongs to the `build-mcp-app` skill of Anthropic's `mcp-server-dev` plugin, in the GitHub repository anthropics/claude-plugins-official. One package, `@modelcontextprotocol/ext-apps`, serves both sides. In the browser, the widget (the UI rendered inline in chat) uses the `App` class. On the server, she uses the helpers `registerAppTool` and `registerAppResource`.

The reference describes messaging among widget, host and server as bidirectional and persistent. The widget can send to the host with methods such as `app.sendMessage`, and the host delivers data back through handlers such as `app.ontoolresult`.